A General App (OAuth) is the app that a developer creates in Zoom Marketplace when setting up a Zoom Team Chat integration. The Zoom plugin's Team Chat get-started guide, in Anthropic's knowledge-work-plugins repository, makes this the opening action of Step 2, "Set Up App + Credentials." Once the app exists, the developer configures its scopes and feature settings, then gathers credentials from the app config. The guide points to `concepts/environment-setup.md` for this step.